**Q: After a Claude Code update, do I have to restart everything before background sessions work again? And can a stale supervisor pull a newer session back onto an old version?**

Claude Code v2.1.208 addressed both. The supervisor is what starts and restarts the processes of background sessions, the ones shown in agent view (`claude agents`, in research preview).

Previously, a process whose own binary had been replaced by an update failed to start the supervisor until Claude Code was restarted. In v2.1.208 such a process became able to start it from the installed `claude` launcher or from the newest version on disk. The same release ensured that a supervisor running an older version never restarts an idle session started by a newer version onto its own older binary.